The `.env` file in the directory that holds `docker-compose.yml` is where the Docker Compose stack of self-hosted Claude Managed Agents gets its egress gateway, the `cma-egress` proxy between sandboxes and the internet. From that directory, run:

```bash
echo 'CMA_EGRESS__ALLOWED_HOSTNAMES=api.github.com' >> .env
echo 'COMPOSE_FILE=docker-compose.yml:docker-compose.egress.yml' >> .env
docker compose up --build -d
```

`CMA_EGRESS__ALLOWED_HOSTNAMES` holds the hosts that the gateway connects to, with commas between them. `COMPOSE_FILE` loads the gateway's Compose file, and the last command starts the stack.